Priya runs support operations at a furniture retailer. She wants Claude in her team's Slack channel to read order exports from S3, and her first idea is to create an access key and hand it over. Her cloud engineer would rather not manage another long-lived key.

A Claude Tag AWS role connection removes the need for one. Claude signs in to an IAM role in the company's AWS account with a short-lived identity token, then calls AWS with that role's permissions. No access key is stored in Claude.

The token names two things: Priya's organization and the agent making the request, which is Claude's identity in one Slack channel. The role's trust policy, written in AWS, decides which tokens to accept. Her engineer therefore controls who may sign in through the trust policy, and what Claude can do through the role's permissions.